An engineer at a consultancy is writing a chat helper that lets staff book a desk, view the booking, change it or cancel it. The office manager also wants to see the questionnaires tied to a booking.

Zoom calls these bookings workspace reservations. The Zoom plugin's Rooms API reference (`rooms.md` in anthropics/knowledge-work-plugins) nests them under the workspace:

```
GET    /workspaces/{workspaceId}/reservations
POST   /workspaces/{workspaceId}/reservations
GET    /workspaces/{workspaceId}/reservations/{reservationId}
PATCH  /workspaces/{workspaceId}/reservations/{reservationId}
DELETE /workspaces/{workspaceId}/reservations/{reservationId}
GET    /workspaces/{workspaceId}/reservations/{reservationId}/questionnaires
```

The first call lists a workspace's reservations (`listReservations`) and the second creates one (`createReservation`). The next three read, update and delete a single reservation; the update is `updateReservation` and the deletion is `deleteReservation`. The last call lists that reservation's questionnaires. Each single-reservation path contains both the workspace ID and the reservation ID, so the helper has to keep the pair.